An individual spend limit in Claude Enterprise sets a monthly limit for one specific member. It takes precedence over any group spend limit, which is the per-member monthly amount set for everyone in a group. Owners and Primary Owners of an organization on usage-based billing can change it. As with the other spend limits, a member's usage can go slightly over the amount before it pauses.